**Letting Claude check a public status page**

Staff at a food delivery company paste outage information into their incident channel by hand, because Claude can't reach the status service itself. The service needs no key or password.

An allow entry fits. It is a domain entry on a Claude Tag Bundle that lets Claude's network requests through to the hosts it names. The developer creates it with the Claude Tag API (beta, Claude Enterprise organizations only), passing the Bundle's `capp_` ID in Python:

```python
client = anthropic.Anthropic()

domain = client.beta.organization.claude_tag.bundles.domains.create(
    "capp_011CZkZjLP1cWxj5EtMmdgbq",
    match={"hosts": ["status.example.com"]},
    action={"type": "allow"},
)

print(domain.id)
```

By default, the entry permits only `GET`, `HEAD`, and `OPTIONS` requests on port 443. The Enterprise Admin API key needs `write:claude_tag`, and the Bundle must be attached to the incident channel or its workspace.